**Who to call when OEE is 62%**

A composite OEE tells a plant manager that the day was bad, and the components tell them who to call. Two days can both score 62%, one because availability was low, which points to maintenance, and one because quality was low, which brings a different group of people into a different meeting. For this reason the OEE reference in Claude for Manufacturing's `daily-production-report` skill makes separate availability, performance and quality figures a done-when condition: Claude is instructed that the composite never appears by itself.